**Signed out in one Office app, still signed in elsewhere**

Finishing a contract, a freelance designer signs out of Claude in PowerPoint on his Mac, then opens Word and finds Claude still signed in to the client's account.

Signing out of Claude for M365 works per storage location. It deletes both copies of the sign-in (the browser copy in local storage and the second copy in Office-provided storage, where one exists) and the connector tokens from the storage that the add-in is using. Any other Claude task panes sharing that storage are signed out as well.

On macOS each Office app has its own storage, and on Windows two Office apps can have separate storage. An app with its own storage retains its sign-in and connector tokens until the user signs out there, so he signs out in Word too. Tokens kept by Microsoft's sign-in library aren't deleted by signing out.